An online store runs on 30 small programs called services, such as one for search and one for payments. Payments are failing more often, and Dana wants her Claude agent to check whether other services are failing too. That means one tool call per service to get its failure rate.

Without programmatic tool calling, the agent adds each result to the next request like any other tool result. All 30 results then appear in every request for the rest of the task.

With programmatic tool calling, Claude writes a few lines of code that make the 30 calls. The code sorts the results and keeps the top 3, and Claude reads only those 3. The approach works for Dana because Claude writes the code before any tool runs, and "keep the 3 services that fail most" is a rule that needs no preview of the results.